**Inputs in, summary out: a Claude Code pattern**

A new context window is opened apart from the main one, inputs flow into it, and a summary returns. This sequence describes how Claude Code handles a task that has been handed to an isolated assistant, with the work itself done away from the main conversation. The mechanism is subagent delegation, and the assistant doing the work is a subagent.